After configuring a backup model for a network-monitoring assistant, a developer deletes the screen that tells users a request was declined. A week later a declined request reaches the interface with nothing to handle it, and he suspects that the backup was never tried.

His calls go to `claude-fable-5-2` with the Claude API's server-side `fallbacks` parameter (beta), which re-runs a refused request on another model such as `claude-opus-4-8` in the same call. The fallback model can refuse too. On such a request, a final response whose `stop_reason` is `"refusal"` means the whole chain refused. The app still needs its declined screen, and the `stop_details` object that accompanies a refusal supplies a category and explanation. With the TypeScript SDK:

```typescript
if (response.stop_reason === "refusal" && response.stop_details) {
  console.log(`Whole chain refused: ${response.stop_details.explanation}`);
}
```